The beta Swift package that Anthropic announced on June 9, 2026 adds Claude to Apple's Foundation Models framework as a server-side `LanguageModel`. The term server-side sets Claude apart from Apple's own model in the framework, which is an on-device model. Developers reach this server-side `LanguageModel` through the `LanguageModelSession` API.